**Q: For years I've treated `max_tokens` as my safety net on single calls. Now I'm adding tools and thinking to a Claude API agent. Does the same net cover a full run?**

No, and assuming so is an easy trap. With a single call, the request and the turn are the same thing, so the limit seemed to cover both. An agent's tool loop stretches one assistant turn over multiple requests, and `max_tokens` holds for only one of them at a time. A loop that keeps going gets that allowance again on every request. Thinking from the turn's earlier requests also stays in the context and is billed as input. The turn-level feature is the task budget, and Claude is given it as a target for the turn.